**A conversation about beta labels and CMEK on Claude Enterprise**

Tomas, an organization owner, and Wen, who runs reporting, are planning a customer-managed encryption key (CMEK) for Claude Enterprise.

**Tomas:** Can I assume that every beta feature falls outside our key?

**Wen:** The label alone doesn't settle it. Beta and research preview features might not be covered by CMEK, and they can break in CMEK organizations. Some of them are covered, though. Claude Science is in beta, and our key encrypts it.

**Tomas:** Which betas do we lose?

**Wen:** Claude Security is off regardless of our settings. So are Claude Code contribution metrics from GitHub, which are also in beta. Claude smart reports are off in the same way.

**Tomas:** Do your skill and connector reports survive?

**Wen:** In reduced form. Admin analytics for skills and connectors stop counting usage in chat, and that includes chat in the unified Claude experience, where chat and Cowork come together. I won't see the names of custom connectors, and custom skills and custom plugins appear with a placeholder instead of a name.

**Tomas:** Could you get the names from the Claude Enterprise Analytics API?

**Wen:** No. The API and the claude.ai analytics dashboard are changed alike.

**Tomas:** And the tools people use daily?

**Wen:** Our key covers Claude in Chrome, Cowork in Claude Desktop, and Office agents, Claude for Outlook among them. It also covers Claude Code on the CLI, along with its message content.

**Tomas:** Then we check the list of turned-off and changed features and we're finished.

**Wen:** That list isn't exhaustive. We should review it with the team before we set up the key.